Priya, a backend developer at a logistics company, needs to see what jobs exist for one of her environments. Until now she has pieced the picture together from log lines written by her own scripts, and she never quite trusts that the list is complete.

The Claude API has a beta endpoint for this, List Work Items, which lists the work items in an environment. It is a `GET` request to `/v1/environments/{environment_id}/work`. The one path parameter, `environment_id`, is a string that says which environment to look in, so Priya puts her environment's ID into the URL:

```bash
curl https://api.anthropic.com/v1/environments/$ENVIRONMENT_ID/work \
    -H 'anthropic-version: 2026-10-21' \
    -H 'anthropic-beta: managed-agents-2026-04-01' \
    -H "Authorization: Bearer $ENVIRONMENT_KEY"
```

The bearer token has to be the environment key, because List Work Items rejects a Claude API key. The response carries the items in a `data` array.